**Readiness meeting notes: turning on Inference hooks enforcement**

*Scope.* Our Claude Enterprise organization will use Inference hooks to send prompts and tool calls, the default, to our AI security server, which must allow or deny each one before Claude processes it. One team also wants the beta checks on uploaded files and their Microsoft Purview sensitivity labels (MIP labels).

*Test history.* The first attempt used a URL that wasn't `https://` on port 443 and got "URL rejected", the structural-check failure. The second used `localhost` and got "Private or internal IP", which a private or internal IP address or an IPv6 address would also produce. The third used a hostname resolving to a private address and got "Transport error", the result also given for DNS, TLS handshake, and connection failures.

*Current result.* On a publicly routable host, **Test connection** succeeded and reported deny. The tester had re-entered the header values, because the synthetic prompt goes out with what is in the form and not with saved values. We will check the server for a deny-everything default before enforcing. The displayed round-trip time describes one request on a new connection, handshake included.

*Files.* The test included no file frame. It tells us that the server answered, and nothing about file inspection or large request bodies.

*File behavior during failures.* **Block the request** refuses a file and **Allow the request** lets it proceed, with two exceptions. Some failures can refuse a file under either setting, even with file checks off. If Anthropic can't read whether we may use Inference hooks, a file proceeds unchecked under **Block the request**, without our size limit.